**What the pre-registration holds about the screen**

Pre-registration, in an eval-driven Claude cost-reduction search, means writing decisions down in advance, such as the quality floor fixed before round 1. It also carries the outcome of the cost-plausibility screen, the check that determines whether a model tier stays in the model × effort grid or moves to the above-grid extension. Two items from the screen are recorded: the verdict itself, and the basis on which that verdict was reached.